Claude Mythos Preview, Claude Opus 4.5 and Claude Haiku 4.5 are the three models with available status for extended thinking on the Claude API's Messages API. Extended thinking gives Claude a token budget to reason against, at least 1,024 tokens and less than `max_tokens`. A Python SDK request to Claude Haiku 4.5:

```python
client = anthropic.Anthropic()

response = client.messages.create(
    model="claude-haiku-4-5",
    max_tokens=16000,
    thinking={"type": "enabled", "budget_tokens": 10000},
    messages=[{"role": "user", "content": "What is 25% off $120?"}],
)
```

The feature itself is legacy, so prefer adaptive thinking on any model that accepts both.